The `expansion-update` skill, which belongs to the employment-legal plugin in Anthropic's claude-for-legal repository, opens with two file steps. Claude is told first to load the plugin's configuration file, and then to identify the tracker file for the country's international expansion project. The two paths, in that order, are:

```
~/.claude/plugins/config/claude-for-legal/employment-legal/CLAUDE.md
~/.claude/plugins/config/claude-for-legal/employment-legal/expansion-[slug].yaml
```

In the second path, `[slug]` is a placeholder in the name of the country's tracker.